If you typed your email address at claude.ai and clicked "Continue with email", check your inbox: the login link sent there is what gets you into the account. Those who picked "Continue with Google" instead finish by working through Google's prompts. These are the two routes by which a new user first reaches their Claude account, whether or not they go on to subscribe to Pro.